A farm-equipment maker's troubleshooting assistant is called from an older dealer portal that cannot sign requests the AWS way. The portal can only attach a secret string to each call. The developer has already allowed the messages route for the principal, yet calls made with the key do not get through.

Claude Platform on AWS has a separate permission for this. `CallWithBearerToken` is an authentication-layer IAM action that lets a principal authenticate with an API key (a bearer token) rather than AWS SigV4 request signing. It maps to no route, so it is granted next to the route-mapped actions the key holder should perform.

For the dealer portal, the policy allows two actions together: `aws-external-anthropic:CallWithBearerToken` for using the key, and `aws-external-anthropic:CreateInference` for `POST /v1/messages`. If the portal later counts tokens, the developer adds `CountTokens` for `POST /v1/messages/count_tokens`.